**Briefing: preparing a SaaS data pack for an investment committee**

*Tool.* The datapack-builder skill in the investment-banking plugin of Anthropic's financial-services GitHub repository produces data packs, which are standardized Excel workbooks of a company's financial data.

*Metrics to collect.* For a Technology/SaaS business, the skill asks for ARR (Annual Recurring Revenue) and MRR, customers counted by cohort, CAC (Customer Acquisition Cost), LTV (Lifetime Value), churn on a gross and net basis, and net revenue retention. It also captures the magic number, which reflects sales efficiency, and the Rule of 40, the sum of growth % and EBITDA margin %. EBITDA means earnings before interest, taxes, depreciation and amortization. ARR is shown as currency, customer count as a number without $, and rates as percentages.

*Stock-based compensation.* According to the skill, the industry standard in private equity analysis is to add this back to EBITDA as a non-cash operating expense. The same treatment must apply across all periods, and a note is needed if the expense is unusually high or includes one-time grants.

*Which EBITDA to rely on.* The Management Case takes in every adjustment management proposes and accepts the company's own definition of "non-recurring". Its more aggressive adjustments serve to show management's view. For investment decisions the skill recommends the Base Case, which admits only clearly non-recurring items, looks harder at "one-time" charges that keep recurring, leaves out speculative adjustments, and is more defensible to an investment committee.

*Executive summary.* It holds a 2-3 sentence overview of business model, products or services, and geography; a table of revenue, EBITDA and growth rates; 3-5 investment highlights; a brief mention of notable risks; and transaction context where applicable.